**Linked accounts and Claude Opus 5.6 thinking blocks**

Account linking determines where Claude Opus 5.6 thinking blocks remain usable. A block works in the account that generated it or in a linked account; anywhere else the API drops it. On the Claude API, "account" means an organization. With more than one, each stored conversation should be replayed through the account it came from. To shift conversations among organizations you own, ask your account team about linking them. Check this when migrating from Claude Opus 5.5, 5, 4.8, 4.7, 4.6, 4.5 or 4.1, or Claude Sonnet 5.